`subject_prefix` has three useful widths when an Anthropic federation rule matches SPIFFE IDs for Claude API access:

- `spiffe://prod.example.com/ns/inference/sa/worker`, a full ID with no trailing `*`, pins the rule to one workload.
- `spiffe://prod.example.com/ns/inference/*` covers every workload registered under that namespace.
- `spiffe://prod.example.com/*` covers every workload in the trust domain.

Pick the narrowest that fits the use case. The namespace form is appropriate only if all workloads under that path should map to the same Anthropic service account.